**`disable-model-invocation` and `includeGitInstructions`: effect on pre-commit skills in Claude Code**

`disable-model-invocation: true` is skill frontmatter that stops Claude from invoking a skill on its own. Setting it on a `verify` or `simplify` skill, or otherwise stopping Claude from invoking the skill, means Claude Code (v2.1.286 or later) leaves out the instruction to run that skill before each commit.

`includeGitInstructions` is the second switch. With it turned off, the same instruction disappears, and so do all the other built-in commit and PR instructions.

```yaml
---
disable-model-invocation: true
---
```